**One-page brief for an architecture board: Managed Agents permission policies**

Permission policies decide which tool calls an agent in Claude Managed Agents can run. This brief records the feature's maturity, reach and data handling.

**Maturity.** The feature is in beta regardless of model, and requests must include the beta header `managed-agents-2026-04-01`. A beta header unlocks experimental features and new model capabilities that are not yet part of the standard API.

**Reach.** All models are covered, in beta, on the Claude API, Amazon Bedrock, Claude Platform on AWS and Claude Models on Google Cloud (Anthropic managed). Bedrock has one noted difference: agent and MCP toolsets sent without a policy receive `auto`, falling back to `always_ask` where `auto` isn't available.

**Zero data retention (ZDR).** Managed Agents is not eligible. A single exception exists, for self-hosted Managed Agents under Legacy ZDR. A session is a stateful resource, and its transcript remains stored until you delete it.

**HIPAA.** Managed Agents is not eligible, and this covers every sub-feature, including permission policies. No exception comparable to the ZDR one is listed.

**Endpoints these data handling terms apply to.**

- `/v1/agents`
- `/v1/sessions`
- `/v1/environments`

**Practical consequence.** A strict policy such as `always_ask` limits which tool calls execute. It is a control over execution, and the eligibility statuses above hold whichever policy is chosen. To remove a transcript, delete it.